**Q: A teammate apparently registered our bucket for Claude customer-owned storage before leaving, and nobody saved the ID. Registering it again fails. Do we have to pick a different name?**

Not if the failure's `error.details.error_code` is `storage_already_registered`. In Enterprise Frontier Safeguards (beta), that code tells you your organization has already registered this bucket, so an External Storage for it exists. An External Storage is Anthropic's record of your bucket, and it carries the `id` you're missing. Look it up with the Admin API:

```
GET /v1/organizations/external_storage
```

Find the External Storage for your bucket and take its `id`, which looks like `estrg_01SDCCSbTxrXDpWc1phhtcfK`. Use that value in the remaining setup steps, such as activating the bucket after the Terraform file has been applied.